In a fitness tracker's code audit, a filter silently deletes any finding that a second Claude checker rejects, and the lead agent writes its report without knowing those findings existed. Anthropic's orchestration mode example in Python discards nothing at that stage. Its `run_workflow` function runs subtasks as parallel subagents, runs a verification wave that tries to refute each result, and returns both the original result and its verdict to the orchestrator, the main agent that called the `Workflow` tool.

Keeping the pair matters because verifiers are told to default to refuted when uncertain, so a rejection can reflect doubt as well as contradicting evidence. Each verifier is asked for a `report_findings` summary of the form `refuted: <why>` or `confirmed: <why>`, citing the file:line or command output that decided it. The orchestrator sees the claim beside that reasoning and weighs them together.